Claude, according to a nonprofit quoted on the Claude for Nonprofits page, delivers in half an hour what once took an analyst ten days. The organization described it as "finding the needles in our haystack of data," for example where women are having to cross borders to access care. It said such insights reveal unmet need and help it bring care closer to the women who need it most.